Migrating from Claude Sonnet 5.5 to Claude Sonnet 5.6 on the Messages API leaves the price per token untouched but changes behavior. Thinking can't be disabled on Claude Sonnet 5.6. Edits to earlier turns of a conversation return errors by default, so content that precedes thinking blocks sent back to the model has to stay unchanged. Effort, the request parameter that controls how much the model thinks, also has a new default: Claude Sonnet 5.5 used `high`, and Claude Sonnet 5.6 uses `medium`.